**Minimum Claude Desktop version for sending and saving files with managed MCP servers?**

Version 19.28495.1. File transfers with managed Model Context Protocol (MCP) servers in Claude Desktop on third-party (3P) are available in Claude Desktop version 19.28495.1 and later, according to Anthropic's changelog entry of December 16, 2026.

Being on that version doesn't turn the feature on. Sending files and saving files are each off by default, with `mcpFileUploadsEnabled` enabling sending and `mcpFileDownloadsEnabled` enabling saving. The transfers involve the http servers in `managedMcpServers`, and they aren't available in SSH and WSL sessions.